**Recognizing a confirmed channel removal**

```json
{
  "type": "slack_channel_deleted",
  "slack_channel_id": "slch_011CZkZmRt4vNq8sHbYw2KdX",
  "id": "slch_011CZkZmRt4vNq8sHbYw2KdX"
}
```

A body shaped like this means a Slack channel was removed from Claude Tag. Code can read the channel's `slch_` ID from either `id` or `slack_channel_id`, since both hold it, and `"type": "slack_channel_deleted"` marks what happened. It is the response of Remove Slack Channel in the Claude Tag API, a beta available to Claude Enterprise organizations.